**Q: If I merge the per-sub-query lists in my search tool's output, don't I lose track of which query found what, and break Claude's citations?**

Neither has to be lost. When a result prints one list per sub-query, the same passage can appear several times, and each copy is billed as input. Print each passage once, tag it with every query that returned it, and keep the label the model cites it by. The tags preserve the origin and the label keeps citations working. Apply this to new results only, leaving results from earlier turns as they are. Avoid stubs like "already shown above" in place of a repeat, since Claude may search again or drop needed facts. If repeats are only a small share of input tokens, skip the work.